# Decision guide: logins, approvals, and classifiers with Claude's browser use tool

The browser use tool (`browser_toolset_20260801`, Messages API) has Claude act on live webpages through an executor, the code in your application that runs its calls. These decisions determine how much harm a prompt injection, meaning page text written to redirect Claude, can do.

**Can the task run logged out?**
If it can, keep it that way and leave sensitive data and actions out of Claude's reach. If a session is unavoidable, create a dedicated account with low privileges, and continue requiring human confirmation for actions that change the account.

**Does an action have consequences or need consent?**
Purchasing, modifying accounts, messaging, and accepting terms all call for a human's confirmation. Put that gate in the executor ahead of every individual call. A single turn may contain several calls, so each one needs its own check.

**Do you need to turn on injection scanning?**
No setup is involved. In addition to training the model to resist injections, Anthropic runs classifiers automatically when the tool is used. They examine browser output such as screenshots and page text. On supported models such as `claude-opus-5-5`, a flag steers the model to verify that the instruction truly came from you before it proceeds.

**Should you opt out of the classifiers?**
The protection doesn't suit every use case, and workflows with no human in the loop are one example. To turn it off, contact support at https://support.claude.com/en/.

**Can the classifiers replace your own controls?**
They can't. Isolation, host restrictions, human confirmation, and the other precautions stay important while the classifiers are active.